The `/auto-mode-setup` command in Claude Code scans a fixed set of sources every time it drafts trusted-infrastructure entries for the auto mode classifier. It always reads:

* The project's `CLAUDE.md`, `README.md`, config files, and git remotes
* Your `autoMode` and `permissions.allow` settings
* The hosts, buckets, and command names found in commands Claude ran during your recent sessions in this project

From those recent sessions the scan never reads your messages.